An operations head with offices on three continents has two questions before approving an AI project: can staff in every office use it, and will the rollout eat half the year?

Anthropic's case study on Snowflake speaks to both in its list of what Cortex Analyst enables. Cortex Analyst is the Snowflake product into which Claude was integrated, and it converts natural language queries to SQL on complex databases. On reach, the case study lists cross-region inference enabling global deployment and access. Inference is the step in which a model runs and produces an answer. On timing, it lists deployment of sophisticated AI applications in days instead of months. The operations head should read that timeline as the case study's claim about what Snowflake enables its customers to do.